**Header-based discovery in SEP-2127**

Header-based discovery is an alternative that SEP-2127 (created 2026-01-21) considered for MCP Server Cards, the metadata documents that describe remote Model Context Protocol (MCP) servers before a client connects. It would have advertised card locations in HTTP headers, similar to Link headers. The proposal acknowledged that this could work, but a client would first have to send an HTTP request to the main endpoint, which eliminates many of the benefits of pre-connection discovery. SEP-2127 is Final and kept as a historical record.